After a private repository refused to clone on her school district's Linux server, Beth, a web developer, gave up on it and started a new Claude session with a public repository. The server took the old, broken job again while the new one waited.

This can happen in a Claude Code self-hosted environment (public beta on Team and Enterprise plans), where a runner process on the organization's host picks up queued cloud sessions. If a session that failed to start is left in place, the runner can pick it up instead of the new one.

To switch to a different repository, Beth follows this order:

1. Archive or delete the failed session.
2. Start the runner again with the `claude self-hosted-runner` command she used before.
3. Start a new session at claude.ai/code, selecting the environment and the other repository.